**Q: Which registry hosts the proxy image for Claude's MCP tunnels, and does the container need write access to my cert folder?**

The image is `us-docker.pkg.dev/anthropic-public-registry/images/mcp-proxy`, and the Docker Compose quickstart for MCP tunnels on Claude Platform (research preview) pins it by sha256 digest rather than by tag. Both of its mounts are read-only: the proxy config lands at `/etc/mcp-gateway/config.yaml`, and the `./data` directory holding the certificates lands at `/data`.

```yaml
services:
  mcp-proxy:
    image: us-docker.pkg.dev/anthropic-public-registry/images/mcp-proxy@sha256:d243d30642d39857a0579e465cb3b9bf3ae7c1141e83143bb6856777a31467a5
    volumes:
      - ./config/mcp-proxy.yaml:/etc/mcp-gateway/config.yaml:ro
      - ./data:/data:ro
    restart: unless-stopped
```

The `:ro` suffix on each volume marks it read-only.